A recruiter receives an email marked with a restricted tag, and Claude for Outlook shows "Claude is unavailable for this email." Later a colleague forwards her the same thread without any tag, and Claude summarizes it, quoted history included. She reports it as a bug.

This is a known limit of sensitivity label blocking, the Enterprise plan setting that keeps Claude from reading email with Microsoft Purview labels the organization has blocked, for members signed in to their Claude organization. Quoted text inside a reply, forward, or draft is not covered unless that reply, forward, or draft itself has a blocked label. The original's label does not protect the quoted copy. To keep Claude from reading such a thread, the sender should apply a blocked label to the forward or reply itself.